A pull request for a crossword-generating agent carries this description: "Runs the tools on our box, so the conversation now lives only with us." The reviewer doubts the second half of that sentence.

The reviewer is right. The change switches Claude Managed Agents (beta) from a cloud environment to a self-hosted sandbox, in which a worker program on your infrastructure carries out the agent's bash and file tool calls. Claude still runs on Anthropic's side. With either option, the conversation history and tool results go to the Managed Agents service that Anthropic operates, because that is how the model receives the result of each tool call.

Neither option changes how long Managed Agents keeps conversation history, and neither changes its compliance coverage. An accurate description would say that the sandbox's files and processes, such as the word lists and the grid solver, stay on the team's machine.